The skill-creator is what Anthropic names for building and testing a first working skill for Claude, a skill being a workflow taught once and applied consistently. In its January 29, 2026 announcement of "A complete guide to building skills for Claude," Anthropic said to expect about 15-30 minutes for that first skill. The estimate carries a condition: the person knows the top 2-3 workflows they want to automate.